**Zoom Video SDK or Meeting SDK on Android: Keeping the Two Apart**

Zoom's Video SDK and Meeting SDK are treated as separate flows by the Android Video SDK skill in the Zoom plugin, a partner-built Claude plugin published in Anthropic's knowledge-work-plugins GitHub repository. Two contrasts mark the boundary.

| Question | Belongs in a Video SDK flow | Does not belong |
|---|---|---|
| Which interface does the user see? | A fully custom Android video session UI | The Zoom Meeting UI |
| Which values identify the session? | `sessionName` and a token | `meetingNumber` and `passWord`, which are Meeting SDK payload fields |

A developer who wants to design the whole video session interface is in the territory this skill was written for. Once on that route, the developer is warned by the skill not to carry the Meeting SDK fields `meetingNumber` and `passWord` into the Video SDK flow.

The token in the table's second row comes from a server. Video SDK session authentication is token-based and server-generated, and the skill says that generating tokens and handling the key and secret should remain server-side only.

For that reason a backend token endpoint for Video SDK JWT generation appears among the skill's prerequisites. The other three are Android Studio with a supported Gradle/AGP stack, the `mobilertc.aar` package that provides the Video SDK for Android, and a camera/microphone permissions flow with runtime handling.